**Q: Which Gusto calls and fields does month-end-prep read for its payroll cross-check?**

Two calls are involved. The month-end-prep skill in Anthropic's Small Business plugin first calls `list_payrolls` with `include=totals` and keeps the payrolls whose `check_date` falls in the month being closed. From each `totals` it reads `gross_pay`, `employer_taxes`, `employee_taxes` and `net_pay`.

The second call is `list_contractor_payments`, for the same date range, with `group_by_date=true`. From that result the skill takes `total.wages` and `total.reimbursements`. These contractor totals cover US contractors only, and the skill requires Claude to say so in the footnote of the close packet, the xlsx and PDF export that ends the close.